Priya builds desktop apps with Electron and has already embedded Zoom meetings in one of them. Her manager now asks whether the app could also get at the meeting's underlying frames and samples, and whether that would be a quick add-on for the next sprint.

The Raw Data Pattern example page for the Electron Meeting SDK, part of the partner-built Zoom plugin in the anthropics/knowledge-work-plugins GitHub repository, sets expectations in its first line: "Raw data flows are advanced and require hardening." Priya should scope the work as an advanced feature and plan time for hardening it. The same page shows what that involves: a controlled IPC/data path for frames and samples, plus backpressure, buffering, and clean shutdown handling. It also lists risks in performance, sensitive data exposure, and native addon version mismatches.